Signing in with Claude is a Claude Platform feature, launched in beta on December 16, 2026, that lets your users sign up or sign in with their Claude account from your connector, app, or website. You can create the sign-in app in the Claude Console without requesting access. Test it with up to 10 test users, and then publish it for review.